Mei's setup script registers an outside storage entry for her organization and then exits. A colleague reviewing it asks where the step that switches the entry on is, and how to clear away the entry left over from a trial run.

In the Anthropic Python SDK, the beta resource `client.beta.organization.external_storage` has an `activate` method that is a separate call from `create`. Deleting is a further call.

```python
client.beta.organization.external_storage.activate(external_storage_id)
client.beta.organization.external_storage.delete(trial_storage_id)
```

`activate(external_storage_id)` sends POST /v1/organizations/external_storage/{external_storage_id}/activate and returns `BetaExternalStorage`, the same type that `create` returns. `delete(external_storage_id)` sends DELETE /v1/organizations/external_storage/{external_storage_id}, and its return type is different: `BetaDeletedExternalStorage`. Each of the two methods takes only the external storage ID, so Mei adds one line for activation and one for the cleanup.